**I'm updating our architecture diagram for a Claude Opus 4.8 to Claude Opus 5.6 upgrade on Microsoft Foundry. Does the box for where prompts get processed move?**

It moves if your Claude Opus 4.8 deployment is hosted on Azure. On Microsoft Foundry, Claude Opus 5.6 is hosted only on Anthropic, so leaving an Azure-hosted deployment changes where your prompts are processed. The same holds for Azure-hosted deployments of Claude Opus 5.5, Claude Opus 5, Claude Sonnet 5, Claude Sonnet 5.5 and Claude Sonnet 5.6.

Add a new deployment to the diagram as well. On Foundry you create a Claude Opus 5.6 deployment, and your code sends that deployment's name as the model ID.